**Who should delete the old Claude Desktop copies in users' home directories?**

*I have root on our SSH hosts. Now that we preinstall the programs for Claude Desktop SSH remote sessions, can I loop over every home directory and remove the leftovers myself?*

No, don't delete them as root. The copies of the remote server and Claude Code that Claude Desktop left in `~/.claude/remote/srv/` and `~/.claude/remote/ccd-cli/` are for each SSH user to remove from their own home directory. Your part as administrator is the timing: confirm that every device connecting to the host has `sshHostProgramsPreinstalled` on and that no work still runs from those copies, then tell users to go ahead. Claude Desktop won't clear the folders for them.